A museum educator needs three things from one exhibition catalog: a children's summary, a wall label, and a short poem. Her developer planned three separate calls, each sending the same PDF. One Claude API request can cover all of them. The Claude Cookbook PDF notebook, which uses the Anthropic Python SDK with `claude-sonnet-5-5`, pairs a single PDF document block with a numbered prompt that gives every task its own XML-style tags: `<kindergarten_abstract>`, `<moosewood_methods>` and `<homer_results>`. In its example output, each answer appeared inside the matching tags. The developer adapts the pattern:

```python
prompt = """
Please do the following:
1. Summarize the catalog for children. (In <kids_summary> tags.)
2. Write a wall label. (In <wall_label> tags.)
3. Compose a short poem about the exhibition. (In <poem> tags.)
"""
```

This prompt goes in the text block that follows the document block in the user message.